Is a better prompt the right fix for every missed target in a Claude application? No. Some success criteria, and some failing evals (the empirical tests run against those criteria), have a better solution than prompt work. The useful check is whether the criterion in question is controllable through prompt engineering. Criteria that pass this check are the ones that Anthropic's prompt engineering guide for Claude focuses on.